# Worked example: reading a Claude project cleanup in the Compliance API

An administrator wants to know what happened when a team cleaned up a Claude project. The activities come from the Claude Compliance API endpoint `GET /v1/compliance/activities`. The objects below are abbreviated, with `actor` and the other common fields omitted, and the counts are made up for the example.

```json
[
  {
    "type": "claude_project_document_deleted",
    "claude_project_id": "claude_proj_01HX...",
    "claude_project_document_id": "claude_proj_doc_01HX..."
  },
  {
    "type": "claude_project_document_bulk_deletion_audit_truncated",
    "claude_project_id": "claude_proj_01HX...",
    "requested_count": 140,
    "audited_count": 85
  },
  {
    "type": "claude_project_archived",
    "claude_project_id": "claude_proj_01HX..."
  }
]
```

**First object.** One document was deleted from the project. `claude_project_document_id` names the deleted document and `claude_project_id` names the project it was in. The tagged IDs differ in prefix: "claude_proj_doc_01HX..." is a document and "claude_proj_01HX..." is a project.

**Second object.** A bulk request to delete documents from the project failed, and it asked for more documents than were individually recorded in the audit log. `requested_count` is the total the request asked to delete, here 140. `audited_count` is the number that received an individual audit record, here 85. The remaining 55 requested documents have no individual audit record for that request. Neither number counts successful deletions, since this activity describes a failed request.

**Third object.** The project was archived. Archiving is one of three project lifecycle types in the feed: `claude_project_created`, `claude_project_archived` and `claude_project_deleted`. All three include `claude_project_id`, so grouping on that field lines up a project's creation, its document activities and its archiving or deletion.